A design agency wants to see how much Claude usage each customer's work generates. At present, staff type the customer's name into project titles and the operations manager matches them up afterwards.

Claude Desktop on 3P (third-party deployments) has a beta feature for this: the `usageTags` key, shown as "Tags" and available since version 18.57950.0. It is an array of objects that define tags users add to projects and, if the administrator allows it, to chats and sessions. The tags are meant for your collector or model provider.

```json
{
  "usageTags": [
    { "name": "client" }
  ]
}
```

Every entry requires a `name` of up to 64 letters, digits, dots, hyphens and underscores. The tag `client` is sent as `claude.project.client`, and it keeps that name for chats and sessions too, so the manager can group on one attribute.